Among the key principles of the Optimization Function Selection skill, in the bio-research plugin of Anthropic's knowledge-work-plugins repository, are "Avoid Default State" and "Compare, Don't Absolute." The first tells scientists to work actively against irrelevance and non-use, which the skill describes as the defaults for new discoveries and new technologies. The second says to assess impact by comparison rather than in absolute terms, because even a rough comparison beats ignoring impact.